# Questions and Answers: The Evidence Behind a Bid/No-Bid Recommendation

These answers cover how the `customer-inquiry-intake` skill in Anthropic's Claude for Manufacturing plugin treats missing, new and historical information about a customer inquiry.

*The request leaves a field blank that might rule the job out. Does the process stop?*
No. A hard disqualifier, meaning a violation that ends the automated sequence with a no-bid recommendation, must be determinable from stated facts. When it hinges on a missing field, it feeds the score instead. Halting on a blank would be a guess, and the plant would never ask the question that resolves it. Milder concerns also feed the score without stopping anything, for example a difficult-looking date, an awkward material or a tolerance that is tight but achievable.

*The customer replies. Is that a new inquiry?*
It is a revision of the existing one. The reply is handled as new source material, re-enters extraction under its own source reference, and triggers a re-score on the fuller picture.

*What if the reply turns a bid into a no-bid, or the reverse?*
Claude is instructed to say so plainly and explain why. The skill's reference file, `bid-no-bid.md`, holds that a silent reversal is worse than either version, because the estimator can then trust neither.

*Which cost figure from past jobs is used?*
Actual cost on closed work orders. Standard cost records the plan, whereas actual cost records the outcome and reveals whether the last job of that kind made money.

*Why does that distinction matter?*
The file's illustration is a part family that consistently runs 30% over standard. Every win on that family loses money, and the standard cost never shows it.